**Q: Getting 401s and signature errors from the Zoom Meeting SDK in Electron. Where do I look?**

Look at three things: the backend signature claims, time skew, and an app credentials mismatch. That mapping comes from the fast decision tree in the Meeting SDK Electron runbook, part of the partner-built Zoom plugin in Anthropic's knowledge-work-plugins repository. The signature is the Meeting SDK signature/JWT that your backend generates, so inspect the claims it contains. Time skew means clocks that disagree. The app credentials are the Meeting SDK app's Client ID and Secret, so confirm that the ones in use are the ones you expect.